**Q: My container only has bash and git. If the cwc-long-running-agents hooks need anything else, they'll throw an error and I'll notice, right?**

No, and that is the risk. The Claude Code hooks in the `claude-code-config` directory of Anthropic's anthropics/cwc-long-running-agents repository require three tools: `bash`, `git` and `python3`. The hooks parse JSON via python3, and without python3 they silently no-op, meaning they do nothing and give no sign of it. In a container with only bash and git, you would not get an error to alert you. Make sure `python3` is available alongside the other two before you rely on these hooks.